**Serving Streamable HTTP while keeping SSE clients working**

A publisher who offers Streamable HTTP but still has existing clients on the deprecated SSE transport can run both at once, each at its own URL. To advertise this for a Model Context Protocol (MCP) server in the preview MCP Registry, the publisher lists two entries in the `remotes` array of `server.json`:

```json
"remotes": [{"type": "streamable-http", "url": "https://analytics.example.com/mcp"}, {"type": "sse", "url": "https://analytics.example.com/sse"}]
```